Covered Models are a group of Anthropic models, including Claude Fable 5.1, that require 30-day data retention. They aren't available under zero data retention (ZDR) unless Anthropic has expressly authorized that use for the organization, for example under Enterprise Frontier Safeguards. A Claude API organization on ZDR that lacks such authorization has to turn on data retention in the Claude Console before it can use them.